# How to list a session thread's events on Amazon Bedrock with curl

These steps fetch the events of one thread in a Claude Managed Agents session through the beta API on Amazon Bedrock.

**1. Collect the two IDs.** Set `SESSION_ID` to the unique identifier of the session that the thread belongs to, and set `THREAD_ID` to the ID of the thread. Both are strings, and they fill the path `/anthropic/v1/sessions/{session_id}/threads/{thread_id}/events`, which is called with GET.

**2. Set the AWS values.** The request below goes to a regional host, `https://bedrock.$AWS_REGION.amazonaws.com`, and it is signed with AWS SigV4, the AWS request-signing scheme. Export `AWS_REGION`, `AWS_ACCESS_KEY_ID`, `AWS_SECRET_ACCESS_KEY` and `AWS_SESSION_TOKEN`.

**3. Send the request.**

```bash
curl https://bedrock.$AWS_REGION.amazonaws.com/anthropic/v1/sessions/$SESSION_ID/threads/$THREAD_ID/events \
    -H 'anthropic-version: 2026-10-21' \
    -H 'anthropic-beta: managed-agents-2026-04-01' \
    --aws-sigv4 "aws:amz:$AWS_REGION:bedrock" \
    --user "$AWS_ACCESS_KEY_ID:$AWS_SECRET_ACCESS_KEY" \
    -H "x-amz-security-token: $AWS_SESSION_TOKEN"
```

The last three options handle authentication. `--aws-sigv4` tells curl to sign the request for the `bedrock` service in your region, `--user` supplies the access key ID and secret access key joined by a colon, and the `x-amz-security-token` header carries the session token.

The two Anthropic headers are both declared optional on this endpoint. `anthropic-version` is a string, here `2026-10-21`. `anthropic-beta` is an array of AnthropicBeta values, and this call sends a single one, `managed-agents-2026-04-01`.

**4. Read the reply.** A 200 response is a JSON object that holds the thread's events.